`parsed_output` holds the typed value on a reply from `client.messages().parse::<T>()` in the Anthropic Rust SDK (beta), and it is read with `?`. The `parse()` method, available with the `schemars` Cargo feature, makes Claude answer with JSON that matches the Rust type and then deserializes that JSON. The type derives `serde::Deserialize` and `schemars::JsonSchema`.

```rust
#[derive(serde::Deserialize, schemars::JsonSchema)]
struct Order {
    product: String,
    /// Unit price in dollars
    price: f64,
}

let reply = client.messages().parse::<Order>(params).await?;
let Order { product, price } = reply.parsed_output?;
```